`foundry` is the Cargo feature of the Rust `anthropic` crate that enables support for Claude in Microsoft Foundry. The setup also adds `tokio` with its `macros` and `rt-multi-thread` features. Microsoft Entra ID authentication brings in three more crates: `anyhow`, `azure_core` and `azure_identity`.

```bash
cargo add anthropic --features foundry
cargo add tokio --features macros,rt-multi-thread

# For Entra ID authentication, also install the Azure Identity library and anyhow
cargo add anyhow azure_core azure_identity
```